Copying a colleague's example, a developer at a symphony orchestra sees `tags.claude_project[cost_code]` and isn't sure which words to replace. Should the project's name, "Summer tour", go where `claude_project` is?

It should not. In the Usage and Cost Analytics API's beta reports for Claude Enterprise, grouping by a project tag (a label on a claude.ai project) uses the pattern `tags.claude_project[<tag key>]`. The text `claude_project` stays exactly as written, and only the bracketed key varies.

To find the key, look up the tag's name on the tags page under **Organization settings** in claude.ai, make it lowercase, and put an underscore in place of each space. **Cost code** becomes `cost_code`. If the orchestra's tag is named **Concert series**, the Python argument is:

```python
group_by=["tags.claude_project[concert_series]"]
```